Does editing a request in Anthropic PHP SDK middleware come before or after the signature for a cloud platform? The edit comes first, and the changed request is what gets signed. A middleware that sends the request several times, as a custom retry would, has it signed on each of those sends. The reason is placement: token refresh, signing and authorization of cloud platform requests all run inside the innermost `$next` of the chain.

```php
$edit = function (RequestInterface $request, \Closure $next): ResponseInterface {
    $changed = $request->withHeader('my-header', 'value');

    return $next($changed); // signed after the change
};
```